**Result format of registry-browser**

The `registry-browser` skill of the Legal Builder Hub plugin (anthropics/claude-for-legal) lists its results under a line counting the skills found and the registries they came from. Each match gives the skill name, its registry, the description from its `SKILL.md` frontmatter, and two options. The template is:

```markdown
## Search: "[query]"

**Found [N] skills across [M] registries:**

### [skill-name]
**From:** [registry name]
**Description:** [from frontmatter]
[View full SKILL.md] [Install]

### [skill-name]
[...]
```